If Claude Code keeps prompting for a claude.ai connector tool on every call, despite an allow rule and even in `auto` or `bypassPermissions` mode, check how your organization configured that tool. The same cause makes Claude Code deny the call outright in `dontAsk` mode or in a `-p` run where nothing can answer a prompt. This happens when the organization has set the connector tool to `ask` and that setting has reached the Claude Code session.